**If our OTel collector goes down for ten minutes, will the Claude apps gateway hold the telemetry and send it once the collector is back?**

No. The Claude apps gateway relays telemetry to the destinations listed under `telemetry.forward_to` in `gateway.yaml`, but it has no buffer, no retry, and no storage for that data. An export that fails to reach a destination is dropped, so those ten minutes leave a gap.

The developer's client won't reveal the problem, because the gateway returns a success response to the exporting client whether or not delivery worked. The sign of a failing destination is the warning that the gateway writes to its own log, so look there when data is missing.